**The Shortcut Plugin for Claude**

Shortcut is a plugin listed in the Claude marketplace at claude.com/marketplace/plugins/shortcut, under the tagline "Manage Stories, Epics, Docs, and Workflows in Shortcut." It lets a person handle the stories, epics, iterations, docs and workflows in a Shortcut workspace by writing requests to Claude in natural language.

The marketplace listing describes five kinds of work. With the plugin, Claude can create and update stories, write and edit docs, plan iterations, track progress toward objectives, and search across the workspace. Some of these activities change what Shortcut holds, such as writing a doc or updating a story. Others read what is already there, such as searching or checking progress. The listing gives one purpose for all of them: keeping planning and documentation in step with the work a team is shipping.

Access follows the person who is asking. In the listing's words, "Claude works with your own Shortcut account and permissions, so it sees and changes only what you can." The rule covers both reading and writing. A search across the workspace reaches only the material that the user's account can view, and an edit to a story or doc is limited to what that same account is allowed to change. Two teammates whose Shortcut permissions differ would each find Claude bounded by their own permissions when they make the same request.